**Auditing who called Microsoft 365 tools in Claude Desktop**

An administrator who wants a per-user record of approved tool calls to the local Microsoft 365 connector can get it from the organization's OTLP telemetry collector. Nothing arrives while `otlpDesktopLogLevel` stays at its default of `error`, so the key has to be changed to `info` or `debug`. Claude Desktop on 3P then delivers the records with `service.name` equal to `claude-desktop`. The ones to retain in the collector are those whose log body reads `builtin_m365_call`, the name of the event.